**Getting login-dependent features back in Claude Code**

A session authenticated by an Anthropic profile or by federation variables loses access to the Claude Code features that rely on a claude.ai login. To restore them, first take the profile or variables out of use, then restart Claude Code and pick your claude.ai account through `/login`. Confirm with `/status`: a lingering `Profile` row means another profile or federation source is still set and needs the same treatment. The features this brings back include `/schedule` and claude.ai connectors.